**Q: Why is research the usual example for pushing subagent work onto a cheaper model in Claude Managed Agents? What's special about it?**

It comes down to what the delegated part consists of: searching, reading and extracting. Those steps pull in a large number of input tokens while demanding little hard reasoning. In a Managed Agents multiagent session (beta), a worker agent's tokens are billed at its own model's rates, so moving that token-heavy reading from a Claude Opus 5.6 coordinator to a Claude Haiku 5.5 worker puts the bulk of the volume on the smaller model. Only the worker's report returns to the coordinator, whose context stays small. If the reading task needs more judgment, Claude Sonnet 5.6 is the alternative worker model. Planning, checking and synthesis remain with the larger model.